**Seeing the unparsed reply and tuning the wait**

Ingrid debugs a Java translation service for a publisher. On version 0.5.0 of Anthropic's library she routes traffic through a sniffing tool just to look at the HTTP reply itself, and she wants finer control over how long the client waits.

Anthropic Java SDK 0.6.0, dated 2025-03-05, added raw response access, which exposes the response underlying a call. It also allowed configuring timeouts granularly.

The upgrade came with a warning: 0.6.0 made a breaking change by refactoring the multipart form-data implementation. Multipart form data is the HTTP format for sending a body in several parts, such as files. Ingrid moves to 0.6.0, replaces the sniffing tool with raw response access, sets her timeouts in the client, and checks any code that relied on the earlier multipart implementation.